The Cash Flow Statement is Tab 4 of the standard Excel workbook in datapack-builder, a skill from Anthropic's Investment Banking plugin. Its purpose is analysis of cash generation and use. It covers operating cash flow, for which the indirect method is preferred. Investing cash flow includes capex (capital expenditure), acquisitions and asset sales. Financing cash flow includes debt issuance or repayment, equity and dividends. The tab also reports the net change in cash and the beginning and ending cash balances.